An MCP server that needs OAuth sign-in won't get it from a Claude Code hook: MCP tool hooks never begin that flow, so the sign-in has to be done first through `/mcp`. Connection matters as well, since an `mcp_tool` hook fails when its server isn't connected at the time of the tool call. A server that connects only when the hook calls its tool is one showing the `cached` status.